**Q: Credentials for a Zoom Meeting SDK Web Client View embed: what's the full list?**

The Meeting SDK Web Client View 5-Minute Preflight Runbook, in the Zoom plugin of Anthropic's knowledge-work-plugins repository, lists three groups. First come the Meeting SDK app credentials, meaning the Client ID and Secret. Second is a Meeting SDK signature/JWT, which is generated on the backend. Third are the meeting identifiers, namely `meetingNumber` and the password, together with a ZAK for host start flows when one is needed. The ZAK is the conditional item: the runbook ties it to flows in which a host starts the meeting.